**Case and Unicode form in tag comparisons**

`Finance` and `finance` are different project tag values to the Claude Admin API, and so are two spellings of an accented word that use different Unicode forms. The beta project tag endpoints compare values exactly, including case. Tag key names get the same treatment: whatever name code puts in `tags` must reproduce the tag key's `key` character for character. This is the exact match rule for tag key names and values.